**Two sources of PDFs, one upload routine?**

*Our Rust service sends reports to Claude. Older ones sit in an archive folder, while fresh ones come out of a renderer as a buffer. Am I stuck maintaining two separate upload code paths?*

Only the constructor differs. The Files API in the Anthropic Rust SDK accepts an `Upload`, the value that describes the file being sent, and there are two ways to build one:

- For the archived files on disk, call `Upload::from_path("report.pdf")`.
- For the renderer's in-memory output, call `Upload::from_bytes(bytes, "report.pdf")`, which takes the data and a file name.

Both use the same `.content_type(...)` call, so `"application/pdf"` is set identically in each branch. After that, one shared line handles either case: `client.files().upload(upload).await?`. The disk version in full:

```rust
let upload = Upload::from_path("report.pdf").await?.content_type("application/pdf");
```